**I always assumed the Anthropic Java client either reads `ANTHROPIC_API_KEY` or needs the key pasted into the source. I've already logged in with the `ant` command-line tool. Do I still need to paste one for local testing?**

No, and hardcoding a key is the thing to avoid. In the Anthropic Java SDK, `AnthropicOkHttpClient.fromEnv()` resolves credentials from any of three places: the `ANTHROPIC_API_KEY` variable, the `ANTHROPIC_AUTH_TOKEN` variable, or a profile created by `ant auth login`, the Anthropic CLI's login command. Your existing login profile is therefore a valid credential source.

```java
import com.anthropic.client.okhttp.AnthropicOkHttpClient;

var client = AnthropicOkHttpClient.fromEnv();
```

This is the preferred way to build the client for local development, including work with Managed Agents.